**Troubleshooting: Claude Opus 4.6 model IDs across platforms**

*Symptom.* An application that calls Claude Opus 4.6 on the Claude API is moved to Amazon Bedrock, and its configuration still holds the model ID `claude-opus-4-6`.

*Cause.* Amazon Bedrock serves Claude Opus 4.6 on the `bedrock-runtime` endpoint, through the InvokeModel and Converse APIs, and that endpoint uses Bedrock-style model IDs. The plain ID is not the one listed for Bedrock.

*Fix.* Change the ID to `global.anthropic.claude-opus-4-6-v1` for Bedrock and leave the other platforms alone. The full mapping for Claude Opus 4.6 is:

| Platform | Model ID |
| :--- | :--- |
| Claude API | `claude-opus-4-6` |
| Amazon Bedrock (`bedrock-runtime`) | `global.anthropic.claude-opus-4-6-v1` |
| Microsoft Foundry | `claude-opus-4-6` |
| Claude Platform on AWS | `claude-opus-4-6` |
| Claude Models on Google Cloud (Google managed) | `claude-opus-4-6` |
| Claude Models on Google Cloud (Anthropic managed) | `claude-opus-4-6` |

*A likely mix-up.* Claude Platform on AWS and Amazon Bedrock are separate platforms. Claude Platform on AWS takes the plain `claude-opus-4-6`, so a rule such as "use the long ID on anything from AWS" picks the wrong value there.

*Has the model been retired?* Claude Opus 4.6 is a legacy model, yet its status is "Active (legacy)" and it remains available. It launched on February 5, 2026, and will not be retired before February 5, 2027. A team that is already editing its model configuration can use the occasion to weigh a move to Claude Opus 5.6, the current Opus model, which Anthropic suggests considering.